**Group availability for plugins on Claude Enterprise**

Group availability is a Claude Enterprise feature that gives a user group its own availability setting for a plugin, separate from the setting for the whole organization. For example, one team can have a plugin installed by default while the rest of the organization doesn't see it. The feature is limited to Enterprise, and a Team plan has no group setting.